**`open_telemetry` with a provider and content mode in Python**

`open_telemetry` on the Anthropic Python SDK client accepts a dictionary of OpenTelemetry settings, so one constructor call can choose a tracer provider and record content:

```python
# provider is an OpenTelemetry TracerProvider
client = Anthropic(
    open_telemetry={"tracer_provider": provider, "traces": {"content_mode": "content"}}
)
```

The `tracer_provider` key selects the object that gets the SDK's spans. Nested under `traces`, the `content_mode` value `content` includes prompts and responses in them. Passing this argument overrides all `ANTHROPIC_OPEN_TELEMETRY*` environment variables.